Midpage Legal Research, a plugin in the Claude marketplace, covers US case law, statutes and regulations, and it also reaches live dockets from both federal and state courts. With the plugin, a user can review dockets and filings from PACER as well as dockets and filings from state courts. Using it requires a Midpage account.